A student building a command-line flashcard tool in Rust wants the smallest program that asks Claude something and prints the answer. Anthropic's Rust SDK, the `anthropic` crate (public beta), does this in a few lines. `Client::from_env()` creates the client and reads the API key from the `ANTHROPIC_API_KEY` environment variable. `MessageCreateParams::new` describes the request, `client.messages().create` sends it, and `message.text()` returns the reply's text.

```rust
use anthropic::{
    Client,
    types::messages::{MessageCreateParams, MessageParam, Model},
};

#[tokio::main]
async fn main() -> anthropic::Result<()> {
    let client = Client::from_env()?; // reads ANTHROPIC_API_KEY

    let params = MessageCreateParams::new(
        Model::ClaudeOpus5_6,
        [MessageParam::user("Hello, Claude")],
        1024,
    );
    let message = client.messages().create(params).await?;

    println!("{}", message.text());
    Ok(())
}
```

The call is asynchronous, so it is awaited inside a `#[tokio::main]` function. The request types come from `anthropic::types::messages`, and the model chosen here is `Model::ClaudeOpus5_6`.